**Troubleshooting: mods go missing under a Claude Code policy mod**

These entries apply to an organization that runs a policy mod, a Claude Code plugin whose `plugin.register` hook checks other mods as they load. They assume the check is a function named `checkMod` with this fail-closed JavaScript handler:

```javascript
on('plugin.register', checkMod).catch(async ($, e, next) => {
  if (e.tier !== 'user') return next(e)
  if (e.provides && !next.called) return next({ ...e, provides: { ...e.provides, modules: [] } })
  return { refuse: 'Acme policy check failed, so this mod was not loaded' }
})
```

**A user's mod is absent, but the rest of its plugin works.** One cause is that `checkMod` threw before calling `next`. With `e.provides` present (Claude Code v2.1.326 or later) and `next.called` false, the handler forwards the event with `modules` set to an empty array. That stops the unchecked mod and leaves the rest of its plugin to load. Fix the error in `checkMod`.

**A user's whole plugin is absent.** Look for an exception thrown after `checkMod` called `next`. The handler sees `next.called` as true and falls back to `{ refuse }` with its reason. On v2.1.326 or later a refusal keeps the whole plugin out, along with its MCP servers and the hooks in its `hooks/hooks.json`.

**Every installed mod stopped working, the policy mod included, while built-in mods continue.** The worker thread that runs installed mods may have crashed. After three crashes, Claude Code can unload all mods that aren't built in, and the organization's mods get no exemption. The session then runs without the policy mod. The mods remain off until the user runs `/reload-plugins` or starts a new session.

**An unchecked mod loaded despite the handler.** Check whether `checkMod` exceeded its time limit, a case for which the handler can't be relied on.